**How can I see which GitHub repos a Claude Tag Bundle opens up to Claude, and does the response leave anything out?**

Call Get Bundle Repositories in Anthropic's beta organization API:

```
GET /v1/organizations/claude_tag/bundles/{bundle_id}/repositories
```

It returns the GitHub repositories to which the Bundle grants Claude write access or read-only access, identified by their current names. Two kinds of access are missing from the response. Access to a personal account's repositories is not returned, and neither is access that Claude's GitHub App cannot use now. A Bundle can therefore hold repository access that this call does not show.